An accessibility-fixing agent for city websites has no limit on its planning model, and the developer trims long plans afterward with her own string slicing, once the tokens are already generated.

A cap on the Claude advisor tool (beta, header `advisor-tool-2026-03-01`), which lets an executor model consult a stronger advisor model, works better. Anthropic's recommended starting point is `max_tokens: 2048` on the Messages API tool definition, here in Python:

```python
tools = [
    {
        "type": "advisor_20260301",
        "name": "advisor",
        "model": "claude-opus-5-6",
        "max_tokens": 2048,
    }
]
```

Unlike slicing, the cap does more than cut. The server passes the advisor its remaining-token budget, and the advisor shapes its response to fit. On a hard reasoning benchmark (n = 40 per configuration), Anthropic measured roughly 7x lower mean advisor output at 2048 than with no cap, near-zero truncation, and no detectable quality degradation. She should confirm this on her own workload.